Before the daily meeting, a senior equity analyst named Tomás needs a short summary of what happened while he slept across the companies his team follows. The equity-research plugin in Anthropic's repository anthropics/financial-services has a slash command for this job, `morning-note`. Its instruction to Claude is one sentence:

```
Load the `morning-note` skill and draft a concise morning note covering overnight developments, earnings reactions, and trade ideas across the coverage universe.
```

The command first loads a skill with the same name, then asks for a brief note on three topics: overnight developments, earnings reactions and trade ideas.

Tomás still has to check the result himself. The repository's README says that its agents draft analyst work product, including research notes, "for review by a qualified professional" and that they do not make investment recommendations. The trade ideas are draft material, and he is responsible for verifying them.